Oskar's MCP server asks the person using it to open a link partway through a task. To launch his company's desktop program directly, he made the link use a custom scheme instead of a web address. When he tries the flow in his test client, nothing opens and a refusal appears.

He is seeing a deliberate rule in MCP Inspector v2. A URL elicitation, where a server asks for a URL to be opened, works only for `http` and `https` URLs. Any other scheme is refused, and the Inspector shows the reason. The rule follows from the Inspector's purpose: it connects to servers that have not been vetted, so it treats what they send, links included, as hostile input.

To test his flow in the Inspector, Oskar needs his server to supply an `http` or `https` URL in the elicitation.